**Which agreement covered Team and Enterprise use of the Claude Science desktop app**

The legal agreement for the now-closed Claude Science desktop app depended on the user's plan. For a person on a Team plan or an Enterprise plan, use of the app was subject to Anthropic's Commercial Terms (anthropic.com/legal/commercial-terms). Standalone access ended on December 16, 2026, or January 8, 2027 for Enterprise, and Claude Science has moved into Claude.